Old tool results and thinking blocks can become stale or irrelevant in Claude's context window. Anthropic's April 2026 article on agent harness design pairs two mechanisms that work in opposite directions. One is skills, which let Claude assemble its own context window by reading in a full skill if a task requires it. The other, which Anthropic calls the inverse, selectively removes outdated material and is known as context editing.